**Q: I thought structured output from an MCP tool had to be a JSON object. My tool naturally returns a list, so do I need to wrap it?**

A bare array is allowed. In Model Context Protocol (MCP) version 2026-07-28, the structured result of a `tools/call` request goes in the optional `structuredContent` field of the `CallToolResult`. That field accepts any JSON value: an object, array, string, number, boolean or null.

One condition applies. If the tool defines an `outputSchema`, the value in `structuredContent` has to conform to it, so your list needs a schema that describes an array. Leaving `structuredContent` out entirely is also valid as far as the `CallToolResult` type goes, whereas the `content` array with the unstructured result remains a required field.